A subtitle-timing tool is written in TypeScript, and its developer plans to run the agent's tool execution on a stripped-down server that has Node.js 20 and few utilities.

That server isn't ready for the TypeScript SDK worker, which serves a `self_hosted` environment in Claude Managed Agents (beta). This worker requires Node.js 22 or later, plus `unzip` and `tar` on the `PATH`. A quick check covers all three:

```bash
node --version
command -v unzip tar
```

TypeScript is the only SDK worker with additional binaries to install. The Python and Go SDK workers need none, because those SDKs extract archives with their standard libraries. Whichever language the developer picks, the base requirement stays in force: a Linux or macOS host with `/bin/bash` at that exact path.